Midway through matching payments to bills, a developer who supports his company's finance team sees a request fail with "unknown field". He wonders whether the assistant will now try similar-sounding names until one works.

The `tres-invoice-bill-matching` skill in the TRES Finance plugin for Claude Code tells Claude not to guess. It warns that field names, enum values and argument shapes in the TRES GraphQL schema can drift. When a query or mutation errors with "unknown field" or "invalid enum", Claude is to inspect the schema with one of two calls and adjust the request:

```
introspect(<TypeName>)
build_query(<operationName>)
```

The first takes a type name and the second takes an operation name. The skill adds that operations it marks "verify at runtime" are the ones most likely to need this.